**Script written, image built. What command kicks things off, and how many containers will I see?**

For a self-hosted, sandbox-per-session setup in Claude Managed Agents (beta), run this on the host machine:

```bash
ant beta:worker poll --on-work ./spawn.sh
```

This starts the poller from the `ant` CLI. It claims work and invokes `spawn.sh` one time for every work item it claims. Each invocation launches a fresh sandbox that serves a single session, and the script forwards that session's details into it. So expect one launch per claimed work item, with no container shared among several sessions. The claimed work item reaches the script as JSON on standard input. Anthropic's example script starts the sandbox with `docker run --rm`, but a spawn script can launch a sandbox on any platform.